**`storage_profile_mismatch`** and **`transcripts_storage_required`** are Claude Admin API error codes for attaching a customer-owned Amazon S3 bucket to a workspace under Enterprise Frontier Safeguards (EFS, in beta). `storage_profile_mismatch` means the bucket and the workspace must have the same user profile, or both have none; do what the error's `message` says. `transcripts_storage_required` means the request must also set `transcripts_storage`, the `inference_data_privacy` field that sends Transcripts and Safety Cases to your bucket.